Both `tool_use_input_max_bytes` and `tool_result_max_bytes` limit how many bytes of each tool block the Compliance API's remote session messages endpoint (Claude Enterprise only) returns. Each defaults to 10,000 bytes. The value `-1` requests the server maximum, about 1 MiB for each string:

```bash
curl --fail-with-body -sS -G \
  "https://api.anthropic.com/v1/compliance/apps/sessions/remote/cse_01WpQrStUvXyZaBcDeFgHjK6/messages" \
  -H "x-api-key: $ANTHROPIC_COMPLIANCE_ACCESS_KEY" \
  -H "anthropic-version: 2026-10-21" \
  --data-urlencode "tool_use_input_max_bytes=-1" \
  --data-urlencode "tool_result_max_bytes=-1"
```

The value `0` is invalid and returns 400 Bad Request.